`desktopSessionCleanupPeriodDays` is the Claude Code setting that puts an age limit on transcripts of sessions you started or last continued in Claude Desktop's Code tab. The setting has a version requirement. Without a limit, Claude Code keeps those transcripts at any age. Claude Code ignores any limit and deletes the transcripts after `cleanupPeriodDays` when your organization's configuration requires it, for example when `cleanupPeriodDays` from managed settings is in effect or when the HIPAA configuration applies to your sessions.